**Namespaces for OpenTelemetry tracing with the Anthropic C# SDK**

Six namespaces cover tracing code for Claude API calls made with the Anthropic C# SDK. `Anthropic.Core` supplies `OpenTelemetryContentMode`. `System.Diagnostics` supplies `ActivitySource` and `Activity`. `OpenTelemetry.Context.Propagation` supplies `TraceContextPropagator` and `PropagationContext`. The other three are `Anthropic`, `OpenTelemetry` and `OpenTelemetry.Trace`.

```csharp
using Anthropic;
using Anthropic.Core;                      // OpenTelemetryContentMode
using System.Diagnostics;                  // ActivitySource, Activity
using OpenTelemetry;
using OpenTelemetry.Context.Propagation;   // TraceContextPropagator, PropagationContext
using OpenTelemetry.Trace;
```